**Q: What access do people get by default when I add them to a tracker I built in Claude? I figured they'd be editors.**

They start as commenters. When you add teammates to a shared artifact such as a tracker (an artifact is something Claude builds from a chat), commenter is the default role for anyone you add.

You can change that. If a teammate should enter information or check off tasks without being able to alter the tracker itself, make them a contributor. Access levels are set for each teammate and run from viewer to editor, so pick the level that suits each person after adding them. What you can make and share depends on your Claude plan.